Food-cart owners in Manhattan text a small assistant each morning to decide how much iced coffee to brew. Their first question is about today's conditions, which the assistant cannot know from training data alone.

Claude's web search tool gives it real-time web content with cited sources. The basic version, `web_search_20250305`, goes in the `tools` list of a Messages API request. With the Python SDK and `claude-opus-5-6`:

```python
client = anthropic.Anthropic()

response = client.messages.create(
    model="claude-opus-5-6",
    max_tokens=4096,
    messages=[{"role": "user", "content": "What's the weather in NYC?"}],
    tools=[{"type": "web_search_20250305", "name": "web_search", "max_uses": 5}],
)
print(response)
```

The tool entry needs just `type` and `name`. `max_uses` is optional; here it limits the turn to five searches. The API runs the searches itself. If an administrator has disabled web search for the organization, the request fails with a 400 error instead.